Getting bare JSON from Claude Sonnet 5.5 without structured outputs need not raise output token use much. If the step-by-step working relocates from the visible reply into thinking, the total stays about level with `high` effort, and a prompt-requested JSON answer nearly always arrives with no surrounding text. The Claude API settings that produce this relocation on multistep tasks are adaptive thinking together with `xhigh` effort.